Lena, a freelance C++ developer, has a bot that now appears in a Zoom meeting's participant list. Next she needs the sound and picture, and she isn't sure when to ask for them or in what order.

The Zoom plugin's Meeting SDK Bot (Linux) guide, in anthropics/knowledge-work-plugins, starts raw recording, which enables the raw data flow, once the SDK callback `onMeetingStatusChanged` reports `MEETING_STATUS_INMEETING`. The bot gets an `IMeetingRecordingController` and checks it for null, checks permission, starts raw recording, and then subscribes to audio and video. It stops if either call returns something other than `SDKERR_SUCCESS`. Shortened, without logging:

```cpp
if (status == MEETING_STATUS_INMEETING) {
    IMeetingRecordingController* recordCtrl =
        meetingService->GetMeetingRecordingController();
    if (!recordCtrl) { return; }

    SDKError canRecord = recordCtrl->CanStartRawRecording();
    if (canRecord != SDKERR_SUCCESS) { return; }

    SDKError err = recordCtrl->StartRawRecording();
    if (err != SDKERR_SUCCESS) { return; }

    subscribeToRawMedia();
}
```

`subscribeToRawMedia()` is the guide's own function that attaches the audio and video subscriptions.